**Q: I figured I'd hand my token URL to Anthropic somewhere so Claude Managed Agents could call it. Where does that go?**

You publish it instead. For workload authorization grants (beta, available by request), which are the JWTs that agents exchange for an access token to your MCP server, Anthropic discovers the token endpoint through the metadata that MCP authorization defines. When your protected resource metadata lists several authorization servers, Anthropic uses the first.

Then update your authorization server metadata. Add the JWT bearer grant type to `grant_types_supported`. Optionally, add the grant profile to `authorization_grant_profiles_supported` to advertise support. The values to add are these:

```json
{
  "grant_types_supported": ["urn:ietf:params:oauth:grant-type:jwt-bearer"],
  "authorization_grant_profiles_supported": ["urn:ietf:params:oauth:grant-profile:wag"]
}
```

Only the second field is optional.